**Continuing a conversation across API calls**

A developer who wants Claude to respond in light of earlier turns cannot send only the newest message. Each call must carry the complete history of the conversation so far, which the developer's own code keeps and resends. The reason is that Anthropic's Messages API is stateless: nothing from a previous request carries over by itself. This principle appeared as the expected answer to a test question in the Claude Cookbook's RAG (retrieval augmented generation) guide of July 2, 2024.